"Always on" is the Claude API thinking category in which a model uses adaptive thinking (Claude determines when and how much to think) and the developer cannot turn it off. These models belong to it:

| Model | ID |
| --- | --- |
| Claude Fable 5.2 | `claude-fable-5-2` |
| Claude Fable 5.1 | `claude-fable-5-1` |
| Claude Fable 5 | `claude-fable-5` |
| Claude Mythos 5.2 | `claude-mythos-5-2` |
| Claude Mythos 5.1 | `claude-mythos-5-1` |
| Claude Mythos 5 | `claude-mythos-5` |
| Claude Opus 5.6 | `claude-opus-5-6` |
| Claude Opus 5.5 | `claude-opus-5-5` |
| Claude Sonnet 5.6 | `claude-sonnet-5-6` |